**`client.Beta.Files.Upload` (Go SDK, Claude Managed Agents)**

`client.Beta.Files.Upload` is the beta Go SDK method that uploads a file for use in a Managed Agents session. It accepts `anthropic.BetaFileUploadParams`, whose `File` field takes an open file such as the value from `os.Open("data.csv")`. The returned object's `ID` identifies the upload and is the value supplied when mounting the file in a session.

```go
csvFile, err := os.Open("data.csv")
if err != nil {
    panic(err)
}
defer csvFile.Close()

file, err := client.Beta.Files.Upload(ctx, anthropic.BetaFileUploadParams{
    File: csvFile,
})
if err != nil {
    panic(err)
}
fmt.Printf("File ID: %s\n", file.ID)
```